**Which compactions count against a thinking block**

A thinking block on a Claude model with preserved thinking, `claude-haiku-5-5` for example, is affected only by compactions that happen after it was produced. Earlier ones have no bearing on its validity. When a compaction block, the API-written summary from the beta feature `compact-2026-09-04`, is already in the conversation, newly produced thinking is bound to that block. It then remains valid through subsequent compactions as long as they meet the conditions: a preserved-thinking model, kept turns adjacent and unchanged, and stable `system` and `tools`.